Examples in prompts are, according to Anthropic's October 14, 2024 announcement of example management in the Anthropic Console, one of the most effective ways to improve model response quality. Anthropic says they especially help in getting Claude to follow a specific output format precisely. It lists three benefits: accuracy (less misinterpretation of instructions), consistency (the desired output formatting), and performance (better handling of complex tasks).